**Q: Can someone walk me through giving a team lead the ability to run smart reports in Claude Enterprise? I'm an Owner but have never done it.**

As an Owner you can set up this delegated access in three steps:

1. Go to **Analytics > Smart reports** (claude.ai/analytics/insights) and click "Manage access." This opens the **Who can run reports** screen.
2. Under **Add people**, type the team lead's name or email and pick them.
3. Find them under **People with access**, and in the **Can run reports on** column choose the groups, departments, or cost centers they may report on.

Step 3 is required, since the person isn't saved until they have a scope. "Smart reports" must already be turned on for the organization, and the team lead must be on the **Custom roles** access level.